Eval health audits are repeated at two fixed points, whether the eval was newly written or brought in from elsewhere. The first is just before the first full paid pass, the initial run over the whole case set that incurs Claude API cost. The second is just before round 1 of a hillclimb, the iterative tuning of a prompt or configuration against the eval's score.